What happens to the screenshots and page text that an application sends back after Claude acts on a webpage? They count as API request content, so a zero data retention (ZDR) arrangement governs them where one exists, and the standard retention policy governs them otherwise. This works because the browser use tool (`browser_toolset_20260801`) is ZDR eligible. The eligibility is not unconditional, since Covered Models come with restrictions.